A quick "Hello" message to `claude-opus-5-6` might call for a short wait and extra attempts: five seconds instead of the default 10 minutes, and up to five retries instead of the default 2. In the Anthropic Python SDK, both numbers can apply to that Claude API call alone. They are passed as `timeout` and `max_retries` to `with_options()`, and the request is chained after it:

```python
client.with_options(timeout=5.0, max_retries=5).messages.create(
    model="claude-opus-5-6",
    max_tokens=1024,
    messages=[{"role": "user", "content": "Hello"}],
)
```